Sizing a node pool for a greenhouse-automation vendor, an engineer counts the replicas that will normally run for the link between claude.ai and the company's sensor server, gets two, and prepares to reserve room for exactly that.

The Kubernetes prerequisite for a Claude Enterprise MCP tunnel stack is room for three pods. Every pod requests 1 CPU and 1 GiB of memory. Two pods run, and a rollout adds one more.

| State | Pods | CPU requested | Memory requested |
| --- | --- | --- | --- |
| Running | 2 | 2 | 2 GiB |
| During a rollout | 3 | 3 | 3 GiB |

The engineer should size the pool for the second row, with 3 CPUs and 3 GiB available in total, so that the extra pod has a place during a rollout.